# Code tour: a book-citation extractor in the Claude Go SDK

This program asks Claude Opus 5.6 for a title and an author, using structured outputs (a response that follows a JSON schema you supply). The schema is written by hand as a map.

```go
type Citation struct {
	Title  string `json:"title"`
	Author string `json:"author"`
}

func main() {
	client := anthropic.NewClient()

	message, _ := client.Messages.New(context.TODO(), anthropic.MessageNewParams{
		Model:     anthropic.ModelClaudeOpus5_6,
		MaxTokens: 1024,
		Messages: []anthropic.MessageParam{
			anthropic.NewUserMessage(anthropic.NewTextBlock(
				"Extract the book: I just finished Middlemarch by George Eliot.",
			)),
		},
		OutputConfig: anthropic.OutputConfigParam{
			Format: anthropic.JSONOutputFormatParam{
				Schema: map[string]any{
					"type": "object",
					"properties": map[string]any{
						"title":  map[string]string{"type": "string"},
						"author": map[string]string{"type": "string"},
					},
					"required":             []string{"title", "author"},
					"additionalProperties": false,
				},
			},
		},
	})

	for _, block := range message.Content {
		switch variant := block.AsAny().(type) {
		case anthropic.TextBlock:
			var citation Citation
			json.Unmarshal([]byte(variant.Text), &citation)
			fmt.Printf("%#v\n", citation)
		}
	}
}
```

**Stop one, the call.** `anthropic.NewClient()` creates the client, and `client.Messages.New` takes a context plus `anthropic.MessageNewParams`. The user turn is a text block wrapped in `anthropic.NewUserMessage`.

**Stop two, the nesting.** The schema sits in `anthropic.JSONOutputFormatParam`, which sits in `anthropic.OutputConfigParam`. Other SDKs fill the same slot under other names. C# and Java place a `JsonOutputFormat` inside `OutputConfig`, and TypeScript puts the result of `jsonSchemaOutputFormat()` in `output_config.format`.

**Stop three, the struct.** A map schema on the way out doesn't force a map on the way back. The loop ranges over `message.Content`, the type switch on `block.AsAny()` selects `anthropic.TextBlock`, and `json.Unmarshal` fills `Citation` through its `json` tags.

**Side door.** To have the Go SDK transform a map schema, pass it through `BetaJSONSchemaOutputFormat()`. That function is used on the beta API, and the program above doesn't call it.